**Thinking stripping on Claude Haiku 4.5: what a new user message removes**

Claude Haiku 4.5 keeps only the thinking from the turn in progress by default. Thinking blocks are the parts of an assistant response that hold Claude's reasoning, and a developer sends them back through the Claude API with the conversation history. As soon as the history gains a user message that isn't a tool result, Claude Haiku 4.5 removes every earlier thinking block from the context. The developer doesn't have to delete any of them. Claude Sonnet 4.5, Claude Opus 4.1, Claude Opus 4 and Claude Sonnet 4 share this default on platforms that still serve them.